A funding digest reads better when it can say what a company does, as in "The company, an AI infrastructure startup founded in 2021, is expanding into...". To get that context, S&P Global's funding-digest skill (in its partner-built plugin within anthropics/financial-services) has Claude fetch brief descriptions of the companies behind significant deals, which it defines as large rounds or notable shifts in valuation. This happens in Step 4 of the workflow, through `get_company_summary_from_identifiers`:

```
get_company_summary_from_identifiers(identifiers=[notable_companies])
```